A social media assistant at an animal shelter is preparing one adoption campaign for several places: an Instagram story, a TikTok, a LinkedIn post and a printed poster. She needs her AI agent to have a reference for the canvas that each destination calls for.

The CoDesign plugin in the Claude marketplace includes that reference as a skill named `formats`. The plugin's listing describes it as a canvas-format reference for CoDesign designs, with one file per screen or print format. The formats it names include `ig-post`, `ig-square`, `ig-story`, `tiktok`, `yt-shorts`, `widescreen`, `linkedin-post`, `x-post`, `youtube-thumbnail`, `deck` and `poster`. Because every format has its own file, her four destinations correspond to four entries: `ig-story`, `tiktok`, `linkedin-post` and `poster`.